A prompt longer than 100,000 tokens that also runs on US-only infrastructure can be subject to two pricing rules together: a higher price for the long prompt, and a 1.1x data residency multiplier on that higher price. The multiplier comes from the Claude API setting `inference_geo: "us"`. The model on which it extends to long-context prices for prompts over 100,000 tokens is Claude Haiku 5.5.